In the Claude marketplace, a plugin's listing can show a developer tier, and the tier "Verified" marks plugins from developers whose identity Anthropic has verified. One plugin with this tier is an open gallery of animated backgrounds that move behind the chat in Claude Desktop's Code tab. It is called Backdrop, and its developer is BasaltLabs.